**If I merge both project endpoints of the Claude Enterprise Analytics API, is deduplicating on project ID enough?**

It won't remove anything, because no project ID appears on both endpoints. You do need both calls for full coverage: `/v1/organizations/analytics/apps/chat/projects` for classic projects and `/v1/organizations/analytics/projects` for the new projects experience. Classic figures exclude new-experience usage, so they can drop as users start using it.

Upgrades are the tricky case. Upgrading a classic project archives it, leaves its chats in the classic project, and creates a project in the new experience with its own `chan_` ID. That upgraded project can then appear on both endpoints under two different IDs, and no field links them. A merged project count can therefore include it twice.